Property ordering can cost a value in structured outputs on Claude 5.5 and earlier models, Claude Mythos Preview included. Here the optional `notes` precedes the required properties:

```json
{
  "type": "object",
  "properties": {
    "notes": { "type": "string" },
    "name": { "type": "string" },
    "email": { "type": "string" },
    "age": { "type": "integer" }
  },
  "required": ["name", "email"],
  "additionalProperties": false
}
```

If Claude begins with `name`, then `notes` can't appear, even when the input supplies it. The request succeeds anyway, returning for example `{"name": "John Smith", "email": "john@example.com", "age": 35}`.